**Claude Tag in channels shared across Enterprise Grid workspaces**

Inside a Slack Enterprise Grid, one channel can span several workspaces. Claude Tag, the Claude app you mention as `@Claude`, answers in such a channel under two conditions: every workspace in it belongs to your one Claude organization, and an admin hasn't turned Claude off for these channels. It then works with only the organization's default access and settings. A repository or an instruction set up for that channel doesn't apply, and a notice in the thread mentions this from time to time.